**Q: I'm new to this and keep seeing people mention "hooks" in Claude Code. What actually is one?**

A hook in Claude Code is a custom shell command that you create, and it executes automatically when a targeted event occurs in your session. The event might be Claude being about to write a file, or you submitting a prompt. You choose the event and supply the command. Anthropic describes hooks as triggers that fire before or after certain actions, and lists several jobs they can do: intercepting actions before they execute, injecting context for the agent, automating approvals, and blocking operations before they happen.